Assuming that positions are counted from one, the volunteer behind a model railway club's wiring assistant subtracts 1 before scrolling to a cited paragraph. The page consistently lands one paragraph too early.

The club's guides are sent through the Claude Messages API as `search_result` blocks, one text block per paragraph, with citations enabled. In the `search_result_location` citations that come back, `start_block_index` and `end_block_index` behave like a Python slice over that result's `content` array. The start counts from 0 and is included, and the end is excluded. No adjustment is needed:

```python
blocks = result["content"][citation["start_block_index"]:citation["end_block_index"]]
```

Joined together, the text of those blocks equals the citation's `cited_text`. A start of 0 with an end of 1 means the first paragraph alone, while a start of 2 with an end of 3 means the third.